A plan that Terraform saves for a later apply can end up holding a live secret, depending on where the Claude API credential was written. With `anthropics/anthropic`, Anthropic's beta Terraform provider, this happens when an API key or token sits in the `provider "anthropic"` block. The rule applies even when an API key is the only credential that works: keep keys and tokens out of that block.